**Q: What can the Claude Security plugin do once it's installed in Claude Code? I'm wondering whether I can aim it at just a pull request.**

A: Run `/claude-security` to open the plugin's menu, which offers three jobs. **Scan codebase** covers the whole repository or a scoped part of it. **Scan changes** covers the current branch's diff, a pull request's diff, or one commit. **Suggest patches** takes a report's findings and turns them into patch files. A pull request falls under Scan changes, with one condition: the pull request's branch must be checked out.